**Q: Do I need a separate permission to use analytics chat in Claude? I assumed an admin had to grant it on top of dashboard access.**

There is no extra permission. Analytics chat, where you ask Claude plain-language questions about your organization's usage, requires the same permissions as the rest of the analytics dashboard. A quick test: open Analytics and look for the All activity view. If you can already see it, you have access to analytics chat as well.

The other condition is the plan. Analytics chat is available on the Enterprise plan, so both things must be true: your organization is on Enterprise, and your account can use the analytics dashboard.